**Explain customer-owned storage in one paragraph**

*I have to brief my team tomorrow. What does this feature change, what does the work involve, and is there anything we can't undo?*

Customer-owned storage belongs to Enterprise Frontier Safeguards (EFS), an Anthropic program that is in beta. It changes where a workspace's Sealed Safety Data is kept: the data goes to a bucket in your own cloud account. The work has three parts. You create the bucket, you connect it in the Claude Console, and you confirm that Sealed Safety Data arrives in it. Tell your team about one commitment up front: the first time the bucket is used for a workspace, it becomes tied to that one Anthropic organization, together with its name, key, and roles. Treat that tie as permanent.